**Q: Which effort level is cheapest overall on the Claude Platform? My coding jobs all end in a test suite, and I want to pick one setting and forget about it.**

Since tests check your results, a single fixed setting isn't the cheapest option. The effort parameter governs how much thinking, tool calling, and self-verification a Claude model does, and lower effort usually costs less per task. When a task's outcome can be checked, run every task at a low effort level first. Let the tests identify the failures, then re-run only those at a higher level. Tasks that pass on the cheap attempt never incur the higher cost. Anthropic computed this policy for Claude Opus 5.5 on a SWE-bench Pro subset, where `low` with failures re-run at `high` cost a little over half as much as running everything at `high`.